# Decision Guide: Adding the Anthropic SDK for Java to a Build

Two questions come up when a team adds the Anthropic SDK for Java: which dependency syntax to write, and which license to record.

## Which syntax?

The choice follows the build tool that the project already uses. Both forms point at one library on Maven Central, whose group ID is `com.anthropic` and whose artifact ID is `anthropic-java`. The examples pin version 3.27.0.

*If the project builds with Gradle,* a single `implementation` line carries group, artifact and version, separated by colons:

```kotlin
implementation("com.anthropic:anthropic-java:3.27.0")
```

*If the project builds with Maven,* the same three values are spread across the child elements of a `<dependency>` element:

```xml
<dependency>
  <groupId>com.anthropic</groupId>
  <artifactId>anthropic-java</artifactId>
  <version>3.27.0</version>
</dependency>
```

Converting from one form to the other changes only the notation. The part before the first colon becomes `groupId`, the middle part becomes `artifactId`, and the last part becomes `version`.

## Which license?

The SDK moved from the MIT License to the Apache License, Version 2.0, so the answer depends on timing.

- For the project as it is licensed now, record the Apache License, Version 2.0.
- For a version released before the change, record the MIT License, which continues to cover it.
- For third-party contributions merged before the change, the MIT License also remains in force.

The build tool has no bearing on this second question, since Gradle and Maven fetch the same artifact.